`S256` is the PKCE method that Claude Platform OAuth (beta) requires. PKCE is specified in RFC 7636, and the requirement covers every authorization request without exception. A request with no PKCE challenge gets an `invalid_request` error. At the code exchange, a `code_verifier` that doesn't match the authorization code returns `invalid_grant`, and that mismatch uses up the code.